**Reference: the 22 tools in the Swagger listing**

The Swagger entry in the Claude marketplace on claude.com names 22 tools. The listing gives the names in a single list; they are grouped here by the object each name refers to.

| Group | Count | Tools |
|---|---|---|
| Portals | 4 | `list_portals`, `get_portal`, `create_portal`, `update_portal` |
| Portal products | 7 | `list_portal_products`, `get_portal_product`, `create_portal_product`, `update_portal_product`, `delete_portal_product`, `publish_portal_product`, `list_portal_product_sections` |
| Tables of contents | 3 | `create_table_of_contents`, `list_table_of_contents`, `delete_table_of_contents` |
| Documents | 2 | `get_document`, `update_document` |
| APIs | 6 | `search_apis_and_domains`, `get_api_definition`, `create_or_update_api`, `create_api_from_prompt`, `scan_api_standardization`, `standardize_api` |

Several patterns in the names help in remembering the set.

Portal products form the largest group, and this group holds the only tool whose name begins with "publish": `publish_portal_product`.

Two names begin with "delete": `delete_portal_product` and `delete_table_of_contents`. The four portal tools cover list, get, create and update.

Documents have the smallest group, with one get tool and one update tool. The table-of-contents group uses different verbs, namely create, list and delete.

In the API group, one name joins two actions, `create_or_update_api`, where portals and portal products have separate create and update tools. Standardization appears twice, once as a scan (`scan_api_standardization`) and once as an action (`standardize_api`). The remaining three API names concern searching (`search_apis_and_domains`), fetching a definition (`get_api_definition`) and creating from a prompt (`create_api_from_prompt`).

Sixteen of the 22 tools concern portals, portal products, tables of contents and documents, and six concern APIs.